At a radio station, the scheduling agent asks the program director to approve a command that archives last week's playlists. While she is in a meeting, a later command reshuffles those same playlists, although the developer had expected the pending approval to act as a gate.

A pending approval doesn't block the shell. In a cloud environment of Claude Managed Agents with async tools (beta, header `managed-agents-2026-04-01`), the scripts that the agent starts share their thread's shell. The server can delay a `bash` call until the thread's running `bash` call ends, even if another script made it. A call that waits for your confirmation, however, doesn't hold the shell, so later calls can run first.

To keep the order, the reshuffle should be issued only after the archive call returns its result, or both steps should go into the one command that she confirms.